**Where settings live when Argo CD owns the install**

An orchestra's small IT team manages its cluster through Argo CD. To adjust a setting on the Claude Enterprise MCP tunnel that links Claude to the rehearsal-scheduling tools, a developer starts typing a `helm upgrade` command from memory.

Argo CD has its own steps for deploying a change. Edit the values in the tunnel's Application, and then start a manual sync. After the sync, watch the rollout and list the pods:

```bash
kubectl -n mcp-tunnel rollout status deployment/mcp-tunnel
kubectl -n mcp-tunnel get pods -l app.kubernetes.io/component=gateway
```

An install with another install name uses it in place of `mcp-tunnel`. The change is complete when no old pod remains and each new pod is Ready, meaning connected to Anthropic. Check an egress policy or other `networkPolicy` edit beforehand, because it reaches running pods immediately.